Keeping one group from reading, using or managing another group's Agent Skills takes separate Google Cloud projects when you run Claude Models on Google Cloud (Anthropic managed). Splitting the Skills across workspaces is not enough. Each Skill does belong to a single workspace, yet IAM roles cover the whole set of workspaces inside a project, so the same role applies in all of them. On this platform, the project is the unit that separates Skill access, and the workspace is not.